**A tool result does not travel alone**

Getting a stopped script moving takes more than its missing data. The client sends the Claude API the full conversation: the original user message, the assistant turn that paused, and then the new result. Two blocks in that assistant turn tie the exchange together. One is the `server_tool_use` block with the name `code_execution`, which holds the script. The other is the `tool_use` block that the script triggered, marked like this:

```json
"caller": {"type": "code_execution_20260120", "tool_id": "srvtoolu_abc123"}
```

Replaying this history is how paused code resumes in programmatic tool calling, which requires code execution tool version `code_execution_20260120` or later.